**Are scheduled deployments generally available yet? Which header and platforms?**

They are still in beta, and that status applies on every model. Scheduled deployments, the Claude Managed Agents feature that lets an agent start sessions on a recurring cron schedule, require the beta header `managed-agents-2026-04-01`. You can use them on three platforms, each with beta status: the Claude API, Claude Platform on AWS, and Claude Models on Google Cloud (Anthropic managed). In the Python SDK the methods sit under the beta namespace, for example `client.beta.deployments.pause(deployment.id)` for lifecycle control and `client.beta.deployment_runs.list(deployment_id=deployment.id)` for reading run history.